Lucía, a data scientist, has a plain Markdown page of steps for reviewing notebooks and wants an agent to treat it as a reusable procedure. For Claude Managed Agents (beta `managed-agents-2026-04-01`), that page becomes a skill's `SKILL.md`, stored in its own directory under `.claude/skills/` at the repository root. The file opens with YAML frontmatter carrying `name` and `description`, and the instructions follow. The `cookbook-audit` skill begins like this:

```
---
name: cookbook-audit
description: Audit an Anthropic Cookbook notebook based on a rubric. Use whenever a notebook review or audit is requested.
---
# Cookbook Audit
...
```

Lucía adds a similar block with her own name and description above her existing steps. When a session on an Anthropic-hosted `anthropic_cloud` environment mounts the GitHub repository, both values go into the agent's system prompt along with the skill's path. Self-hosted sandboxes don't support this discovery.